**Knowing when Claude Code needs you without checking the transcript**

You don't have to keep rereading a Claude Code transcript to learn whether something is ready. An alert tells you when a reply from Claude is complete, when a tool finishes after running for more than 5 seconds, and when a dialog or prompt such as a permission request awaits your answer. That alert is the terminal bell, which Claude Code rings in screen reader mode. Because it's the terminal's standard alert, your terminal application's bell setting is where you turn it off.